A mining company's IT portal lists the teams in its Claude Enterprise (claude.ai) organization, and support staff keep asking where each one came from. Today the developer answers by comparing names against an export from the company's login system.

The Admin API records the origin directly. These teams are groups, which connect members to custom roles under role-based access control. That term is the `rbac` seen in paths like `/v1/organizations/rbac_groups` and in scope names like `read:rbac_groups`.

Every group has a `source_type` field with one of two values. A group created in claude.ai has `direct`, and a group provisioned by the organization's identity provider has `scim`. The portal can call `GET /v1/organizations/rbac_groups` with an Enterprise Admin API key holding `read:rbac_groups`, then show an origin column based on `source_type`. Group endpoints exist only for Claude Enterprise and are not available to Claude Console organizations.